# Troubleshooting: no branch of the webhook handler ever runs

**What you see.** Claude Managed Agents webhooks reach your Python endpoint, the signature verifies, and the route responds normally, yet none of your event-specific code executes.

**Likely cause.** The handler branches on the outer `type` field:

```python
match event.type:
    case "session.status_idled":
        ...
```

In a Managed Agents webhook body, that top-level field only says `"event"`, so a comparison with `session.status_idled` cannot succeed. The kind of event sits one level deeper, in `data.type`.

**What `data` contains.** For a session event, the nested object carries `type`, `session_id`, `organization_id`, `workspace_id`, and an `id` that is deprecated. It does not carry the session's state, because payloads are thin: they hold the event type and resource IDs, and the receiver fetches the rest.

**Fix.** Branch on `data.type`, retrieve the resource through the ID field that bears its name, and answer with a 2xx status. With the Anthropic Python SDK and Flask, where `client` is `anthropic.Anthropic()` and `notify_user` is your own function:

```python
event = client.beta.webhooks.unwrap(
    request.get_data(as_text=True),
    headers=dict(request.headers),
)
data = event.data
match data.type:
    case "session.status_idled":
        session = client.beta.sessions.retrieve(data.session_id)
        notify_user(session)
return "", 204
```

The `unwrap()` call verifies the signature and returns the parsed event. It needs the raw request body, since re-serialized JSON changes the bytes and breaks verification.

**If it still does nothing.** Check the subscription in the Console under Manage -> Webhooks. An endpoint receives only the `data.type` values it is subscribed to, so a correct `case` for an unsubscribed type never has anything to match.